Reaching Amazon Bedrock through a VPC endpoint doesn't by itself rule out resuming a Claude Code session saved on an SSH host. Claude Desktop offers `/resume` only to devices whose requests go directly to Bedrock, and which VPC endpoints meet that test depends on the version. One for `bedrock-runtime` is accepted. Endpoints for `bedrock-runtime-fips` and `bedrock-mantle` are accepted starting with Claude Desktop 7.37095.0.